**Q: Claude Agent SDK, Python. Is there a cap on message size out of the box?**

There is. The `max_buffer_size` option of `ClaudeAgentOptions` defaults to 1MB, which is 1,048,576 bytes. Agents that work with images or large amounts of data can go past that limit, and the result is a buffer overflow error reporting that a JSON message exceeded the maximum buffer size. The default is adjustable, so an agent that will read images or receive large tool outputs can start with a higher value:

```python
from claude_agent_sdk import ClaudeAgentOptions

options = ClaudeAgentOptions(max_buffer_size=10 * 1024 * 1024)  # 10MB
```